# How to put a team on a custom model ID with the Claude apps gateway

These steps restrict one team's Claude Code sessions to `restricted-claude-opus-4-8`, a custom ID already defined in the `models` block of the gateway's `gateway.yaml`.

**1. Create the group in your identity provider (IdP).** The Claude apps gateway has no user directory, no accounts to pre-create and no SCIM endpoint. It authorizes every request from the IdP token and matches policies against the token's `groups` claim. Make a `restricted-projects` group in the IdP and match its exact casing in the policy.

**2. Write the policy.**

```yaml
managed:
  policies:
    - match: { groups: [restricted-projects] }
      cli:
        availableModels: [restricted-claude-opus-4-8]
        enforceAvailableModels: true
        model: restricted-claude-opus-4-8
        env:
          ANTHROPIC_DEFAULT_OPUS_MODEL: restricted-claude-opus-4-8
```

The lines work together. `availableModels` excludes Claude Code's default model, and that alone can make requests fail with a `400` until the developer selects a listed model, for instance through `/model`. Setting `enforceAvailableModels: true` in the same block is the remedy. For a list containing an alias like `sonnet` or a built-in ID like `claude-sonnet-4-6`, it starts sessions on one of those models and points the Default option at it. This list holds only a custom ID, so sessions could still open on the built-in default, and the `model` line prevents that. The `env` variable makes both `opus` and Default resolve to the custom ID.

**3. Redeploy the gateway**, which reads its file once, at startup.

**4. Add members in the IdP and allow for the delay.** A user starts matching the new policy at the next silent refresh, within `session.ttl_hours`. For a Claude Code session that is already open, the new policy's permission rules arrive with the next managed-settings poll, as much as an hour after that refresh.